"Server-executed" and "client-executed" describe where an Anthropic-defined tool on the Claude API runs. Web search and code execution are server-executed. Bash and text editor are client-executed: Anthropic defines them, but your application handles their `tool_use` blocks locally. In the Anthropic Go SDK both kinds are declared the same way, through `ToolUnionParam`, so a declaration such as `ToolBash20250124Param` gives no hint that local handling is required.